**Q: Valid `product` filter values for connector analytics?**

The Claude API's beta Get Connector Usage endpoint, which is open to Claude Enterprise organizations using an API key with the `read:analytics` scope, takes five values for the `product` dimension of `filter[]`:

- `chat_cowork_unified`
- `chat`
- `claude_code`
- `cowork`
- `office_agent`

`chat_cowork_unified` has a condition: it is accepted only where Chat and Cowork unified is available. To limit a day's connector usage to Claude Code, write the filter as `dimension:value`:

```
GET /v1/organizations/analytics/connectors?date=2026-03-10&filter[]=product:claude_code
```

Repeat `filter[]` with another `product` value to match either product surface.